**Which value should I use as the idempotency key in my receiver for Anthropic organization webhooks? I was about to hash the payload.**

Use the event's `id`. Organization webhook endpoints (beta, Claude API) might be sent one event more than once, and a repeated delivery carries the same event `id` as the first. That value also appears in the `webhook-id` header, so you can read it from either place.

Record the IDs you have processed and skip the work when one shows up again. Don't deduplicate on the event type: two `external_storage.failed` events in a row can be separate events, because the `external_storage.recovered` event between them can be missed.